An engineer named Hana maintains an MCP server whose tools sometimes pause to ask the user for input. She wants to see how it behaves with a client that accepts no questions, and then with one that accepts only forms.

These mid-call questions are elicitations, and the experimental `mcpdo` client in the `@modelcontextprotocol/inspector` package sets what it advertises through the `--elicit` flag at connect time. `--elicit off` keeps the server from asking at all. `--elicit url`, `--elicit form` and `--elicit both` choose which modes are advertised: form mode collects field values, and URL mode presents a URL and waits for the user to confirm they finished. The default is `both`.

```bash
mcpdo connect my-server --elicit off
mcpdo disconnect my-server
mcpdo connect my-server --elicit form
```